Seeing `installed but not applied` after reloading plugins in Claude Code means the next step is `/reload-plugins --force`, and the same step applies when Claude Code declined to apply the reload at all. The installation in question happens because Claude Code fills in any missing dependency of a reloaded plugin that it can resolve. On a reload that does go through, `/reload-plugins` confirms this with `(+ N dependencies: <names>) resolved` in its summary.